`amount` can be `null` in the Claude Enterprise Spend Limits API, and the meaning depends on which row holds it. In a member's effective row, the one showing their resolved limit from `GET /v1/organizations/spend_limits/effective`, `null` means unlimited, while `"0"` means that the member cannot use Claude beyond the usage included in their plan. In a configured spend-limit row from `GET /v1/organizations/spend_limits/{id}`, `null` says only that no numeric limit is set. Telling unlimited from included-usage-only therefore takes a look at the member's effective row.